A freelance media buyer has a product launch to set up on several ad platforms and wants to know exactly what she can build from Claude on each one.

The listing for Windsor.ai for Paid Media, a Claude marketplace plugin made by Windsor.ai, names what it can create, and the list differs by platform:

- **Google Ads:** Search, Display and Performance Max campaigns.
- **Meta Ads:** campaigns, ad sets, ads and lead forms.
- **TikTok Ads and ChatGPT Ads:** campaigns, ad groups and ads.
- **Microsoft Ads:** ad groups, keywords and responsive search ads.

By the listing's account, she can create a Performance Max campaign on Google Ads and a lead form on Meta Ads. For Microsoft Ads, the items named are ad groups, keywords and responsive search ads.